A scientist who needs Claude to execute analysis code, look things up in scientific databases, or link to remote compute is describing the tools found in Claude Science (beta). Claude can both author the analysis code and run it within this feature. Pro, Max, Ultra, Team, and Enterprise plans are receiving it through a rollout, and members of Team or Enterprise organizations depend on an Owner or Primary Owner enabling it.